To see a diagram of a Cloudflare Worker, or to run queries against D1 databases, a Claude user can turn to interactive apps built for those two jobs. The marketplace listing on claude.com puts it this way: "Interactive apps draw a diagram of your Worker and let you query your D1 databases." Those apps are part of the Cloudflare connector for Claude.